**Q: I'm new to our legal ops team and someone is about to send me an entity compliance report from the Claude corporate-legal plugin. How is it laid out, so I know where to look first?**

The report from the entity-compliance skill in anthropics/claude-for-legal, produced by `/corporate-legal:entity-compliance --report`, opens with the date and company name and then has six sections in this order:

1. Overdue filings, each with the date it was due.
2. Filings due within the chosen number of days, shown with the registered agent.
3. Filings recently filed in the last 90 days.
4. Filings of unknown status, to be confirmed with the registered agent.
5. Agent-managed entities, whose filings a local agent handles.
6. Good standing.

Most lines follow the pattern entity, state and filing type. Overdue items sit at the top, so they are what you read first.